**Retry elsewhere, retry as is, or report?**

Your code validated a Claude Messages API reply and found it unusable. Switching to another model makes sense when Claude declined to respond, which the response marks as `refusal`. When the reply was neither declined nor cut off by the token limit (`max_tokens`), resending the request or surfacing the failure are the available moves. The field that tells these cases apart is `stop_reason`.